**To keep my Agent Skill small, I'd like it to download its style guide from a web page each time Claude runs it. Any downside?**

Yes, there is a security one. Agent Skills that fetch data from external URLs carry particular risk, since whatever comes back might contain malicious instructions. Writing the Skill yourself doesn't remove the problem: even a trustworthy Skill can be compromised when an external dependency changes over time, and that web page is such a dependency.

Whether the download can happen at all varies by product. Skills on the Claude API have no network access. In Claude Code they have the same full access as any other program on the user's computer. On claude.ai, access may be full, partial, or absent, depending on user and admin settings.